**Governance evidence from the feedback loop**

Governance evidence from Claude's feedback loop, as Claude Academy's AI-native SDLC playbook defines it, comes from the toolchain. It is the literal output of `make test`, the build log, or the screenshot diff that Claude ran and pasted. It is logged in two places, the session transcript and the check run of the pull request (PR), where both the reviewer and any later auditor can see it. The code owner reviewing the PR approves the change, and can concentrate on intent and risk because the mechanical evidence is already attached.